Marco, a freelance web developer, is on a call with a colleague who tells him to click "Scheduled" in the Claude Code Desktop app. Marco's sidebar has no such entry. He sees only "Routines" and suspects he is missing a feature.

Nothing is missing. The Scheduled tasks page in Claude Code Desktop lists two kinds of automated work: local scheduled tasks, which run on the user's machine, and cloud scheduled tasks, which were formerly called routines. Some apps still show the feature under its earlier name.

In such an app, Marco translates two labels. Where his colleague says **Scheduled**, he clicks **Routines**, and where the colleague says **New task**, he clicks **New routine**.